A marketing campaign whose budget was within limits when it was staged for preview still faces the same test at the moment it is applied. Price changes are rechecked against the maximum price move, promotions against their allowed depth, restocks against their size limit, and edits against protected fields. These limits are among the guardrails that the merchant agent, the assistant for store operators in the open-source Claude for commerce blueprint, has checked at both staging and apply time.